**I assumed self-hosting Claude Managed Agents meant API-only. Is there really no web UI, and if there is, how do people log in?**

There is one. A self-hosted Claude Managed Agents server comes with its own console, a webpage at the server's address. People sign in to it through your identity provider, and once signed in they can create agents and run sessions.

The console on your server sits alongside the programmatic routes. Your own code and scripts reach the same server with the SDK or the `ant` CLI, and the admin CLI, `cma-server-admin`, creates environments and their environment keys.